The Playground plugin in the Claude marketplace gives every playground it makes a common set of features, a playground being an interactive single-file HTML explorer. Each one ships with a dark theme, sensible defaults and 3–5 named presets. It also has a live preview that updates instantly as the user adjusts the visual controls.